A company might have a single employee in a state that none of its memos has ever discussed. During setup of Anthropic's employment-legal plugin, Claude handles that case by deferring research and recording a note like `[Montana: 1 employee, no history — research on first issue]`, where Montana is only the illustration. Making up rules for jurisdictions the user never named is ruled out. The instruction belongs to the jurisdiction-table step of the `cold-start-interview` skill in the claude-for-legal repository.